**The SDK thread helper's params after a schema mismatch**

The SDK thread helper, which manages Claude API message threads (beta) for you, can hold on to a response that didn't match your schema. Recovery calls for a new thread whose create request excludes that response and finishes with your own last message. So inspect the helper's params first. If the final entry in `messages` is the faulty `assistant` message, delete it, and only then create the new thread. A create request is the one that sends the full conversation with `"thread": {"type": "create"}`.